**One version header across three platforms**

Tomás maintains a shell script that fetches flagged Claude messages for three business units. One uses Anthropic directly, one goes through AWS, and one goes through Google Cloud. He had been planning a separate version setting for each.

He can use one value. The script calls Get Review Item (`GET /v1/compliance/review/items/{item_id}`), the endpoint of the beta Compliance API that returns a message Anthropic flagged for an organization to review. The curl calls for the direct Anthropic API, for Claude Platform on AWS, and for Google Cloud (Anthropic managed) all send the same line:

```bash
-H 'anthropic-version: 2026-10-21'
```

The `anthropic-version` header is optional on this endpoint. What Tomás does have to vary per platform is the URL and the authentication: a bearer token at `api.anthropic.com`, SigV4 signing on AWS, and a Google access token on Google Cloud.